An import line at the top of a helper script names a niche library for parsing sheet-music files. The developer of a guitar-lesson app wants Claude to use that script when producing practice sheets through the Claude API. His fallback idea is to have the script install the library if the import fails.

Bundling the script with instructions makes it an Agent Skill, and on the Claude API that fallback cannot work. Skills there have only pre-installed packages, and installing new ones during execution is not possible. They also have no network access.

The place to settle the question is the code execution tool documentation, which carries the list of available packages. With the Messages API, Skills run in that tool's container. If the library is on the list, the import can stay. If it is missing, he rewrites the parser with listed packages and removes the install fallback.